**Adding `Beta` to every type name does not work in C#**

Moving Claude API code to the beta endpoint is not a matter of prefixing each class, because Anthropic 13.1.0 for C# applies the prefix unevenly. The parameter objects for creating a message and for counting tokens stay `MessageCreateParams` and `MessageCountTokensParams`. Three option types also stay as they are: `Effort`, `Display` and `Speed`. Helper unions, among them `ContentBlock` and `Tool`, have no prefix either. All of these live in `Anthropic.Models.Beta.Messages`. What comes back in a beta response is different, since its blocks are `BetaContentBlock`.

```csharp
BetaMessage resp = await client.Beta.Messages.Create(betaParams); // betaParams: MessageCreateParams
foreach (BetaContentBlock block in resp.Content) { /* prefixed */ }
```